**Q: Setting up SAML for Claude for Government. My IdP asks for more than the ACS URL and entity ID, and I can't find an SP metadata URL anywhere. Am I missing something?**

Both are on the single sign-on card of the Identity and access page, but one shows up later. For SAML, look at **More values your IdP may ask for**, which lists the remaining details that some identity providers request beyond **Redirect URI / ACS URL** and **SP Entity ID / Audience**. The **SP metadata URL** appears alongside those values after you save the SAML connection. Keep in mind that saving takes effect immediately for everyone, including you, and replaces any OIDC configuration.